Gustavo shows a small "how full is this conversation" meter in his editor extension and refreshes it often. Each refresh set off extra token-counting requests that a rough meter did not need. The extension calls `Query.getContextUsage()` in the Claude Agent SDK for TypeScript, and version 0.3.257 added a `detail` option to that method. With `'summary'`, the answer comes from the last response's usage and local estimates, without per-category token-count API calls. The default is `'full'`, so existing calls that leave the option out do not get the lighter mode. Gustavo passes this for the frequent refresh:

```ts
detail: 'summary'
```

He keeps the default `'full'` for the detailed breakdown panel that users open on request.